Anyone paging through a Claude Managed Agents session with `GET /v1/sessions/{id}/events`, or reading the event history of one of its threads, will find no trace of the incremental text fragments that streamed during generation. Their absence is by design. Those fragments, and the signals announcing them, are sent over the live SSE stream and are not stored anywhere in history. They are the live preview events, `event_delta` and `event_start`, and a client can see them only on an open connection that opted in.